Someone looking up Claude Opus 5.6 on Microsoft Foundry gets a different answer for each hosting. For Messages API classifier refusals (responses in which a safety check declined the request), the model is on the Anthropic-hosted list and off the Azure-hosted one. Six more models split the same way: Claude Fable 5.2, Claude Fable 5.1, Claude Fable 5, Claude Mythos 5.2, Claude Mythos 5.1 and Claude Mythos 5. These seven are listed for Microsoft Foundry (hosted on Anthropic) but not for Microsoft Foundry (hosted on Azure).